ZDR-eligible prompt caching on Claude's `/v1/messages` endpoint, where ZDR means zero data retention and restrictions apply to Covered Models, keeps derived data only. KV (key-value) cache representations and cryptographic hashes are held in memory for the cache TTL, the entry's lifetime, and are promptly deleted after expiry. A developer's prompts and Claude's outputs are not stored.